When configuring a subagent that ships in a Claude Code plugin, you choose from a fixed set of frontmatter fields. `name`, `description`, and `color` are available, as are `model`, `effort`, `maxTurns`, and `autoCompactWindow`. So are `tools`, `disallowedTools`, `skills`, `memory`, `background`, and `omitClaudeMd`. From `experimental`, the supported key is `cacheTtl`. The value `"worktree"` belongs to the remaining field, `isolation`, which accepts no other value:

```markdown
---
name: security-reviewer
description: Reviews code changes for security issues.
model: sonnet
isolation: "worktree"
---
```